**Sent five new plugin IDs to a Claude Tag Bundle, got `plugin_not_available`. Do I need to work out which four were saved?**

None were saved. Adding plugins through the Claude Tag API (beta, Claude Enterprise only) is all or nothing: when any added plugin fails the conditions, the request returns `400` with `plugin_not_available` and stores nothing. The cause is among the new IDs, because the API checks only plugins the Bundle doesn't already hold. Plugins it already holds aren't checked. Fix or drop the failing plugin and resend the full list. If your organization has restricted changes, it might be unable to add any plugin at all.